Seeing Claude Opus 4.5 (`claude-opus-4-5`) marked deprecated on Microsoft Foundry raises two questions: what the label means, and which dates apply. Anthropic's Model deprecations page answers both, as it defines terms like Deprecated and Retired and its dates carry over to Foundry. For any model where Foundry has a separate date, look that date up in Deprecation history.